Marcus is adding a Stop button to an internal chat tool. When someone presses it, the long job should halt and the person should be able to ask for something else in the same conversation.

`ClaudeSDKClient` in the Python Agent SDK fits, because it supports interrupts and the standalone `query()` function does not. The order matters: start the task, call `await client.interrupt()`, drain the interrupted task's messages (including its `ResultMessage`) with a `receive_response()` loop, and only then send the new query and read its answer with a second loop.

```python
import asyncio
from claude_agent_sdk import ClaudeSDKClient, ClaudeAgentOptions


async def main():
    options = ClaudeAgentOptions(allowed_tools=["Bash"], permission_mode="acceptEdits")
    async with ClaudeSDKClient(options=options) as client:
        await client.query("Count from 1 to 100 slowly, using the bash sleep command")
        await asyncio.sleep(2)
        await client.interrupt()

        async for message in client.receive_response():
            pass  # drain the interrupted task

        await client.query("Just say hello instead")
        async for message in client.receive_response():
            print(message)


asyncio.run(main())
```

Without the draining loop, the next read returns the old task's messages.